The `sshHostCommands` setting, which adds SSH connections whose host comes from a command to the Claude Desktop environment selector, has these requirements:

- macOS or Linux: Claude Desktop v3.6556.0 or later.
- Windows: Claude Desktop v4.16336.0 or later.
- Every platform: Desktop signed in with a Claude account.

Windows adds two more conditions. Desktop has to connect through the OpenSSH client, and the entry's `command` must begin with the program's full path.